**Go dev here. Is there a separate module for Claude Platform on AWS, and how is the client built?**

The AWS client for Claude Platform on AWS, Anthropic's own service reached through AWS infrastructure, sits in the `aws` package under the Go SDK's `v2` path. Fetch the SDK with:

```bash
go get github.com/anthropics/anthropic-sdk-go/v2
```

Import that package under the alias `anthropicaws`:

```go
import anthropicaws "github.com/anthropics/anthropic-sdk-go/v2/aws"
```

Then build the client by passing a context and a config:

```go
anthropicaws.NewClient(ctx, anthropicaws.ClientConfig{})
```

With an empty `ClientConfig{}`, the AWS region and the Claude workspace ID have to come from the environment, so set `AWS_REGION` and `ANTHROPIC_AWS_WORKSPACE_ID`. Neither has a fallback value. Requests use bare model IDs such as `claude-sonnet-5-6`.